How much has been spent against plan so far? Where will spend end up at month-end, or at the end of a flight, the period a campaign runs? What daily spend is needed to land on budget? The Whatagraph Marketing plugin for Claude addresses these three questions across clients, channels and campaigns through the item its Claude marketplace listing calls budget-pacing.